Having found published prices for Claude Mythos 5.1, a developer at a network-monitoring company adds it to next quarter's plan for an alert-explanation feature. He assumes that any model with a price can simply be used.

A listed price doesn't grant access. Claude Mythos 5.2, Claude Mythos 5.1 and Claude Mythos 5 are all marked limited availability. Limited access means a model is available only to organizations verified through Anthropic's verification programs, of which the Cyber Verification Program is one example.

The way in is an application: the organization applies to the program that covers its use case. The developer's first step is therefore to identify which program matches the alert-explanation work and have the company apply to it. Until the organization is verified, the plan should rest on a Claude model without the limited availability label.